**Q: I built a delegating subagent in Claude Code with just `Agent` in its `tools` list. It launches in some places but gets refused with "zero tools" when nested. Is `Agent` not a valid name?**

The name is valid. Claude Code has a depth limit for subagents, and it withholds the `Agent` tool from a subagent at that limit. Since your list has nothing else in it, it resolves to no tools there, and Claude Code refuses the launch with "Agent would be spawned with zero tools". The message reports `Agent` under entries that matched no tools in this session.

Either raise the depth limit, or add at least one other tool to the agent's list so that something remains when `Agent` is withheld.